Someone with only a rough idea can get several options by writing, "Here is roughly what I want. Give me three ways you could take it, with a quick sample of each." Alternatively, the person can have Claude conduct an interview first: "Before you start, ask me everything you need to know to get this right." Both wordings come from Anthropic, which offers them for moving from an idea to an output when using Claude Fable 5 in Claude Cowork.